A web developer is building a conversation viewer for reviewers at an insurance company. Text renders properly, but every attempt to show which file Claude opened displays nothing, because the code reads the tool arguments as an object.

Transcripts from the Claude Compliance API's local session messages endpoint (Claude Enterprise organizations, sessions on users' machines) deliver a `tool_use` block's `input` as a JSON-encoded string. The viewer has to parse it first:

```json
{
  "type": "tool_use",
  "id": "toolu_01AbCdEfGhIjKlMnOpQrSt",
  "name": "Read",
  "input": "{\"file_path\":\"tests/auth_test.py\"}",
  "truncated": false
}
```

Each message has a `role` of `user` or `assistant` and a `content` array holding three block types. A `text` block carries `text` and `truncated`. A `tool_use` block carries `id`, `name`, `input` and `truncated`. A `tool_result` block carries `tool_use_id`, `name`, `is_error`, `truncated` and a `content` array of `text` entries.